**How an MCP conformance scenario targets an unreleased spec version**

A conformance scenario for a Model Context Protocol (MCP) Standards Track proposal is merged ahead of the specification release it belongs to, and it moves to the dated version only when that release comes out. The retagging happens as an ordinary part of the release process. Until then, the scenario points at the conformance repository's draft spec-version tag for the upcoming release, as laid out in SEP-2484 (created 2026-03-27).